**Q: I've rewritten my biotech due-diligence prompt for Claude five times trying to get the wording perfect. Is that where the quality comes from?**

Mostly not. What Claude gives back is largely determined by what you give it to read, so your effort is better spent assembling the complete filing set than polishing the request. For biotech due diligence, the required context is:

- SEC filings: the 10-K, the 10-Q and the proxy, as PDFs
- The clinical trial protocol, as a PDF
- The patent filings, as PDFs

Attach all five documents together in one message before you send the prompt. The prompt still needs to state your decision, name the documents and list the deliverables you want.